Dropping the oldest exchanges to shorten a conversation changes the start of `messages`, and so does correcting a typo in an earlier user turn. A subtler case is resending assistant turns or `tool_result` blocks in a serialization that differs from before. Simply adding a new turn at the end is harmless. The safe practice on the Claude API is append-only history with assistant `content` and tool results echoed back verbatim. If an earlier entry is altered, reordered or removed while model, system and tools match, cache diagnostics reports `messages_changed`.